Graded readers for language learners can run to many chapters, and one app lets staff pick which Claude model writes them. To stop stories ending mid-sentence, the developer adopts Resumable Messages, a beta feature (header `resumption-2026-10-08`) that spreads one assistant turn over several requests using a resumption token. In the team wiki he writes: "Eligible for zero data retention (ZDR), so retention is settled for every model in our picker."

That note goes too far. The feature is ZDR-eligible, but the eligibility doesn't cancel a model's own data retention requirements, which stay in force. He should check those requirements for each model in the picker. A second correction belongs in the wiki too: message threads and Message Batches aren't eligible for ZDR, whether or not a request uses Resumable Messages.